**Q: `EACCES` on save. MCP Inspector in Docker, Linux host, local folder mounted at `/home/node/.mcp-inspector`. Why?**

A bind-mounted host directory keeps its host ownership, and the MCP Inspector image runs as the `node` user with uid `1000`. When that user can't write to your folder, saves fail with `EACCES`. On Linux there are two fixes:

- Run the container as yourself by adding this flag to `docker run`:

```bash
--user "$(id -u):$(id -g)"
```

- Or `chown` the host directory to uid `1000`.

The issue comes from using a host directory instead of a named volume such as `-v mcp-inspector-data:/home/node/.mcp-inspector`. Note that persisting this directory turns on file storage of secrets, and `secrets.json` is plaintext unless you supply a key.